`Required update to continue:`, in a message that names the agent proxy, calls for an update in a set order when the runners sit behind a running self-hosted Agent Proxy for Claude Code: update the proxy first, then the runners. A heartbeat refused with status 400 is also fixed by updating the proxy, which means updating its Claude Code. If the proxy's secrets file has an `identity:` entry, limit that entry's cloud access before updating, because a newer proxy can allow cloud calls that the current one refuses.